**Switching modes on Windows and searching the web on Vertex with Claude Code**

Users of Claude Code's native installation on Windows had to learn a different key combination for switching modes as of October 31, 2025. Version 2.0.31 retired alt+m for that job and assigned shift+tab instead. Vertex users gained a capability on the same date, though only on supported models, and that capability was Web Search.